Test rows, internal rows and invalid or fraudulent records are left out of queries by default in a company data analysis skill built with Anthropic's data plugin. The conditions are `[TEST_FLAG_COLUMN] = FALSE`, `[INTERNAL_FLAG_COLUMN] = FALSE` and `[STATUS_COLUMN] != '[EXCLUDED_STATUS]'`, and they hold unless the skill is explicitly told otherwise. Exceptions are written under "When to override":

```markdown
- [SCENARIO_1]: Include [NORMALLY_EXCLUDED] when [CONDITION]
```

These defaults and exceptions form Standard Filters in the template of the data-context-extractor skill, in the anthropics/knowledge-work-plugins repository.